The head of research at a wealth management firm has been asked by his team to approve a Claude add-on. Before reading any further, he wants to know who it was designed for: hobby investors checking a stock, or people who produce analysis as their job.

For the S&P Global plugin in the Claude Marketplace, the listing answers directly. It describes the plugin as "Built for financial professionals who need institutional-grade research and analysis, grounded in the data that moves markets." That wording is the listing's own claim about the intended audience. The skills point the same way: they produce company tear sheets, industry transaction summaries and earnings call previews, and the example outputs are sourced from S&P Capital IQ. His analysts are financial professionals, which places them inside the group the listing names.